An administrator, Farida, gives her support engineers a launcher script that starts Claude Code with `--disable-slash-commands`. One engineer reports that the helper agent he just saved in `~/.claude/agents/` doesn't load, although the same file appeared within seconds on his personal laptop.

The flag accounts for the difference. Claude Code ordinarily watches `~/.claude/agents/` and `.claude/agents/` and picks up new or edited filesystem-based subagents, which are agents defined as markdown files, with no restart. Sessions started with `--disable-slash-commands` don't watch either directory, and they always need a restart to load new files.

Waiting longer won't help the engineer, so Farida tells him to end the session and start it again through the launcher. She also adds a note to the team's setup guide saying that each new agent file requires a fresh session for as long as the script passes that flag.